**Q: I figured a plugin record would have one version field. Does Claude's Get Plugin response really carry two, and does it say what's inside the plugin?**

It carries two version IDs, and they need not match. The example response for `GET /v1/organizations/plugins/{plugin_id}` has `latest_version_id` and `served_version_id`, both prefixed `pluginver_`, next to a boolean `served_version_pinned`. Contents are listed in `components`, where each entry has a `name`, a `description` and a `type` such as `skill`:

```json
{
  "latest_version_id": "pluginver_01KaZmQpRsTuVwXyZ2b4c6d8",
  "served_version_id": "pluginver_01K9wPcHd4Rm2Tx8Vq6Ln3Sb",
  "served_version_pinned": true,
  "components": [
    {"description": "description", "name": "review-pr", "type": "skill"}
  ]
}
```

Since the two IDs differ in this excerpt, code shouldn't treat them as interchangeable. The Plugins API is restricted to Claude Enterprise organizations and unavailable with HIPAA readiness enabled.